A header such as `Mcp-Param-TenantId` or `Mcp-Param-Region` on a Model Context Protocol (MCP) request over Streamable HTTP follows the template `Mcp-Param-{name}`. The `{name}` part comes from an annotation on a parameter in the tool's `inputSchema`: `Mcp-Param-TenantId` traces back to `"x-mcp-header": "TenantId"`, and `Mcp-Param-Region` to `"x-mcp-header": "Region"`. That annotation, `x-mcp-header`, and the naming template were specified in SEP-2243, created on 2026-02-04 and Final in status; changes after finalization are found in the current specification.